After reading the file Claude asked for, a garden-planning app sends a second request containing nothing but the file's text. The developer wonders what else belongs in it.

With Claude's text editor tool on the Messages API, the follow-up to a `view` call repeats the same `tools` list and carries three messages: the original `user` prompt, the `assistant` turn with its `text` and `tool_use` blocks, and a new `user` message holding the `tool_result`. In the Anthropic Python SDK:

```python
response = client.messages.create(
    model="claude-opus-5-6",
    max_tokens=1024,
    tools=[{"type": "text_editor_20250728", "name": "str_replace_based_edit_tool"}],
    messages=[
        {"role": "user", "content": "Check beds.txt for mistakes."},
        {"role": "assistant", "content": [
            {"type": "text", "text": "Let me look at the file."},
            {"type": "tool_use", "id": "toolu_01AbCdEfGhIjKlMnOpQrStU",
             "name": "str_replace_based_edit_tool",
             "input": {"command": "view", "path": "beds.txt"}},
        ]},
        {"role": "user", "content": [
            {"type": "tool_result", "tool_use_id": "toolu_01AbCdEfGhIjKlMnOpQrStU",
             "content": "1: Bed A: tomatoes\n2: Bed B: leeks"},
        ]},
    ],
)
```

The order stays as shown: prompt first, Claude's turn second, result last.